**Self-check exercises: effective organization settings in the Claude Compliance API**

Try each exercise before reading its answer. All of them concern the endpoint that returns the settings in force for one organization under your parent organization.

**1. Name the four things applied before a value is reported.**
Regulatory restrictions (HIPAA is one example), feature-availability rules, organization-type defaults, and inter-feature dependencies. Their combined result is the enforced state, which may not equal what an administrator configured.

**2. A colleague lacks administrator Console access but must compare controls with a documented baseline. Which controls can this endpoint help attest?**
Retention windows, content redaction, single sign-on enforcement, the IP allowlist, and session-duration controls.

**3. How does a client know the shape of `value` in this row?**

```json
{
  "name": "ip_allowlist_ip_ranges",
  "type": "string_list",
  "value": ["10.0.0.0/8", "203.0.113.0/24"]
}
```

It reads `type`. The possible values are `boolean`, `integer`, `string_list`, `provisioning_mode`, and `data_retention`. For comparison, `content_redaction_enabled` is a `boolean`, and `data_retention_periods` is a `data_retention` row whose value can be `{"chat": {"type": "fixed", "timescale": "day", "duration": 90}}`.

**4. What does `ip_allowlist_enabled: true` establish?**
Both that the allowlist is on and that it has one or more active ranges.

**5. Code execution is off. Predict `code_execution_network_egress_enabled`.**
It is `false`, whatever was last stored for egress.

**6. Directory sync has been disabled. Does `sso_provisioning_mode` still report the SCIM (System for Cross-domain Identity Management) mode that was configured?**
No. A configured SCIM mode shows in that row only while directory sync is enabled.